**Side by side: traditional ML and Claude as support ticket classifiers**

Each row below describes a project condition that indicates an LLM such as Claude should be used in place of a traditional machine learning classifier.

| Project condition | Traditional ML | Claude |
|---|---|---|
| Little labeled data | Requires massive labeled datasets | The pre-trained model classifies effectively from a few dozen labeled examples |
| Categories that evolve | Changing an established approach is laborious and data-intensive | Adapts to new classes or revised definitions without extensive relabeling |
| Customers writing in many languages | Typically needs separate models or extensive translation processes per language | Classifies tickets in various languages without either |
| Complex, unstructured text | Often struggles and needs extensive feature engineering | Classifies from content and context, not strict ontological structures |
| Classes defined by conditions | Often leans on bag-of-words models or simple pattern matching | Excels at applying the underlying rules |
| Outliers and ambiguous tickets | Frequently misclassifies them or defaults to a catch-all category | Better interprets context and nuance |

Some terms need a gloss. A labeled example is a ticket paired with its correct category. Feature engineering is the work of turning raw text into inputs that a model can use. A class is defined by conditions when a rule, not a set of samples, states what belongs in it.

The first row has a direct budget effect: working from a few dozen examples significantly cuts data preparation time and cost. The last row carries a qualifier. Better handling of ambiguity potentially reduces the misrouted or unclassified tickets that need manual intervention, but the reduction is not guaranteed.